**Since Anthropic maintains the Rust crate itself now, I assume its interface is frozen and upgrades are safe. Correct?**

That assumption is mistaken. The Anthropic SDK for Rust, published as the `anthropic` crate and maintained by Anthropic as of version 0.1.0, is in public beta. It is pre-release software, and as development continues there may be breaking changes that require updates to your code. Official maintenance therefore doesn't amount to a stable interface yet: a program that calls the Claude API through this SDK today may need edits after an upgrade. Problems and suggestions that come up during the beta can be reported by filing an issue in the `anthropics/anthropic-sdk-rust` GitHub repository.